After the weekly batch of emails to outside law firms has been drafted, a deputy general counsel at a construction group wants one place to see how many cases were covered and whether anything reached his mailbox.

The `/oc-status` skill in the litigation-legal plugin of Anthropic's claude-for-legal repository writes a run summary after processing all matters. The file is dated by run:

`~/.claude/plugins/config/claude-for-legal/litigation-legal/oc-status/[YYYY-MM-DD]/_summary.md`

Its template opens like this:

```markdown
# OC Status Run — [YYYY-MM-DD]

**Matters processed:** [N]
**Drafts created:** [N]
**Gmail drafts:** [created / skipped — reason]
```

"OC" stands for outside counsel. The three lines give the number of matters processed, the number of drafts created, and whether Gmail drafts were created or skipped, along with the reason. The summary sits in the same dated folder as the per-matter drafts and records what ran, what was skipped and why.